Notion created a separate Claude agent for each stage of work: one that investigates, one that plans and one that builds. Product manager Eric Liu told Anthropic, in a Q&A about Claude Managed Agents, that the arrangement is useful because each agent can have its own permissions, its own contexts and its own automations. His example was that the review agent is managed by a few people, while many people can manage the investigator agent.